When you want to review which tools a Claude Code plugin's skills and commands pre-approve, which shell commands they run, and which hook commands the plugin has, run `claude plugin details` on the loaded plugin. That information appears under the `Permissions` heading, which depends on feature-flag fetching and on running Claude Code v2.1.349 or a later version.

```bash
claude plugin details formatter
```